**A surf report agent and a rejected time zone**

Surfers on the US West Coast use an app that summarizes beach conditions. To get search results that suit the region, its developer set the time zone to `"Pacific Time"`, and creating the agent failed.

The setting involved is `user_location` on the `web_search` config entry in Claude Managed Agents (beta header `managed-agents-2026-04-01`). It localizes search results, and it is an object with the same fields as the `user_location` parameter of the Messages API. Its `timezone` must be a valid IANA time zone name, such as `America/Los_Angeles`. Its `country` must be one the search provider supports; otherwise the rejection message ends in `user_location.country: not a country the search provider supports`.

A corrected entry for `configs` in the Python SDK:

```python
{
    "name": "web_search",
    "user_location": {
        "type": "approximate",
        "country": "US",
        "timezone": "America/Los_Angeles",
    },
}
```

`web_fetch` does not take this setting.